**Adding internet search to Claude without writing a search function**

A developer working with Claude on Google Cloud's Vertex AI may expect that giving Claude internet access means building a search function, because other tools need a developer-provided implementation. That step is unnecessary here. Once a short schema is supplied to enable it, the whole search process runs automatically and no search code has to be written. The tool that works this way is Claude's built-in web search tool, declared with the type `web_search_20250305` and the name `web_search`.